A normalized record of one file's accounts, already carrying data-quality flags and already marked to show which figures were inferred and which were read off the page, is what Claude gets back for each statement a prospective client supplies. Producing it takes only two inputs: the file's path and the prospect's name. The worker that does this is the `statement-extract` subagent, dispatched once per file by the prospect-intake skill in Claude for Financial Advisors, Anthropic's plugin for Claude Cowork.